The tests for a museum's rewritten ticketing service fail on a developer's machine, and the cause turns out to be her setup: a build tool will not work inside the sandbox where the session runs. She wonders whether the code has to go back for rework.

The `modernize-verify` command of the Code Modernization plugin for Claude Code, which re-checks modernized code against the legacy system, handles this case separately from other failing tests. When a failure is caused by the current machine, the next step is to run the test suite where the tool works, meaning a terminal outside the sandbox or CI. After that, `modernize-verify` is run again. Keeping the output of that run matters, because a script computes the verdict and counts tests only from files it parses itself: the result file or the raw log of each test run.